**Q: I lost my copy of a token that I'd put in a Claude API vault. I assume a GET on the credential will hand the secret back to me, right?**

It won't. The Claude API's beta Retrieve a Credential endpoint, `GET /v1/vaults/{vault_id}/credentials/{credential_id}`, returns a `BetaManagedAgentsCredential` object. That object represents a credential stored in a vault, but sensitive fields are never returned in responses.

What you do get is descriptive information. A sample 200 response includes the credential's `id`, its `vault_id`, a `display_name`, `metadata`, timestamps, and an `auth` object showing the authentication type and an MCP server URL. That helps you confirm which credential you are looking at, but this endpoint is not a way to recover the token itself.